Translating a large catalog of appliance manuals takes an agent many tool calls, and the developer wants it to finish up near three million tokens. She needs a request that gives her regular moments to check.

Two parameters of threshold compaction (beta `compact-2026-01-12`) go into the same `compact_20260112` edit. `trigger` sets the input token count at which the API summarizes, with a minimum `value` of 50,000. `pause_after_compaction` makes it pause after the summary. In Python:

```python
TRIGGER_THRESHOLD = 100_000
TOTAL_TOKEN_BUDGET = 3_000_000
n_compactions = 0

response = client.beta.messages.create(
    betas=["compact-2026-01-12"],
    model="claude-opus-5-6",
    max_tokens=16000,
    messages=messages,
    context_management={
        "edits": [
            {
                "type": "compact_20260112",
                "trigger": {"type": "input_tokens", "value": TRIGGER_THRESHOLD},
                "pause_after_compaction": True,
            }
        ]
    },
)
```

The budget and the counter are client-side variables. At each pause she increments `n_compactions` and compares `n_compactions * TRIGGER_THRESHOLD` with the budget to estimate usage.